For Claude to sign members in to a connector, the service's admin console must trust the organization's issuer URL for the workspace. A Team or Enterprise admin finds that URL under Organization settings > Connectors: select the connector, click "Set up" beside Managed authorization on the Configuration tab, and pick "Claude-issued" under Identity source. Someone without admin rights at the service forwards the URL and provider's setup guide to someone who has them. Any workspace or tenant ID goes in Claude's tenant field, followed by "Test connection," "Enable and continue," and role selection, which defaults to all roles. This Claude-issued auth (beta) setup is repeated for each connector.